**Carrying a diagnosis's findings into the report**

Confidence in a suspected cause travels as one of three words, `high`, `medium` or `low`, and never as a bare percentage; the field is `leading_cause_confidence`. Next to it, a record from `breakdown-diagnosis` may name the top-ranked candidate in text (`leading_cause`), list the maintenance work orders behind it (`cited_work_orders`), point back to the ranked diagnosis (`diagnosis_ref`) and note whether a change to the PM plan was drafted (`pm_adjustment_proposed`). All five are optional diagnosis fields in the downtime record contract of the claude-for-manufacturing plugin.